# Two ways to deliver a per-turn reminder: with and without the `clear_at` beta

An agent on the Claude API sometimes needs an instruction that matters for a single turn, such as a note that a test run just failed. On models with preserved thinking, such as Claude Fable 5.2 and Claude Mythos 5.2, `thinking` blocks are checked against the earlier conversation, so injecting a reminder and stripping it later invalidates reasoning. Two forms avoid that.

| | Turn-scoped system message | Text block in the user turn |
|---|---|---|
| Beta | `mid-conversation-system-clear-at-2026-08-21` | None |
| Position | Appended after the `tool_result` message it applies to | After the `tool_result` blocks, inside the same user message |
| Older copies | Left in the history | Left in the history |
| How it lapses | The next user message clears it | Claude Fable 5.2, like the other preserved-thinking models, acts on the newest copy |

The first form looks like this:

```json
{"role": "system", "clear_at": "next_user_message", "content": "The last test run failed; fix it before editing other files."}
```

It has limits that affect request building. The message holds `text` content and nothing else. It also accepts no `cache_control` marker, so an application that uses prompt caching sets its breakpoint on the user turn immediately before the reminder.

The meaning of "next user message" deserves attention in tool loops. A user message made up entirely of `tool_result` blocks qualifies. If the model reads the reminder and calls another tool, the message that returns that tool's result clears the reminder, even though no person has typed anything.

One model-specific warning covers both columns: on Sonnet 5.5, a reminder should not be sent after every tool result, whichever form it takes.